**How to apply approved ERP rules with the tres-erp-rule-suggestions skill**

These are the Step 7 actions that the tres-erp-rule-suggestions skill, part of the TRES Finance plugin for Claude Code, gives Claude once the user has approved a rule table. The queries and mutations go through the tres-finance MCP server.

**1. Write the rules file.** Save the approved rules to `data/<org_name>/rules.json`. Mark the default rule, the catch-all fallback for all account fields, with `"is_default": true`. Only one default rule is allowed per integration.

**2. Validate.** Cross-reference each account UUID in `rules.json` against `chart_of_accounts.txt`, the saved list of the organization's accounts. Flag every UUID that is not found, and check for duplicate rule names.

**3. Delete existing rules first, if any are to be removed.** Fetch the current rules with `erp { customRules }`; each one has an `identifier` field. Confirm with the user before deleting, then call this once per rule:

```graphql
mutation { deleteRule(identifier: "rule_id") { status } }
```

**4. Fetch enrichment data.** Run this query before applying anything:

```graphql
query {
  erp(limit: 1) {
    results {
      assetClassNames { id name symbol isVerified assetClassId }
      wallets { id address name parentPlatform }
      allAccounts { name value type }
    }
  }
}
```

**5. Apply.** Only after the user confirms, call the mutation for each rule. The default rule uses `type: "DEFAULT"` here.

```graphql
mutation { upsertRule(rule: $ruleInput) { status } }
```